A static-site publishing agent sometimes receives two requests from Claude in one reply: write a file, then deploy it. The developer worries that she is obliged to fire both at the same moment, even though deploying after a failed write makes no sense.

She isn't. The Claude API leaves the execution order of parallel tool calls to the developer. When tools have ordering dependencies, running the batch sequentially and stopping at the first failure is a valid strategy. Each skipped call still needs an answer: a `tool_result` block with `is_error: true` and a brief explanation.

```json
{
  "type": "tool_result",
  "tool_use_id": "toolu_02",
  "is_error": true,
  "content": "Not executed: the preceding write_file call failed."
}
```

This block goes in the same user message as the result of the failed write.